**Why checking only your own Bundle can miss the blocking rule**

The domain entry that stops a credential's host or token endpoint needn't be in the Bundle you're editing. Any Bundle can hold it, a block on just some methods or paths counts, and an approval requirement reads as a block entry. A full search covers every Bundle the API lists, then claude.ai (Bundles that Claude Tag manages aren't in the API's list), then your Anthropic account team. This is the procedure for `credential_host_restricted`, a `400` on credential requests in the Claude Tag API, which is in beta for Claude Enterprise organizations.